Claude 2.1, its predecessor Claude 2.0, and Claude Sonnet 3 share a single retirement date on the Claude Platform: July 21, 2025. Retirement had a direct effect on the Claude API. From that day, all requests that named any of these three models returned an error. An application built on Claude 2.0, Claude 2.1 or Claude Sonnet 3 therefore had to switch to a different model to keep getting responses.